Why does a coding agent build something other than what an experienced developer had in mind? One explanation begins with the developer rather than the model. Years of experience put knowledge in a developer's head, and the developer supposes, without noticing, that the agent holds the same context. Obvious-seeming requirements are left out, so the agent supplies plausible guesses that frequently differ from the real intent. This account came from David Loker, VP of AI at the code review company CodeRabbit, in an Anthropic article of May 27, 2026.